Kofi is drawing a data-flow diagram for his brewery group's IT handbook. He needs to show when a labeled file or message gets inspected on its way to Claude, and he has drawn a single checkpoint for everything.

The Microsoft 365 connector for Claude needs two paths. This concerns Microsoft Purview sensitivity label blocking, which Owners and Primary Owners set up on Enterprise plans.

For a SharePoint or OneDrive file, the connector reads the label before it downloads the file. Microsoft's search results can include a short excerpt of a file, and the connector removes it before Claude sees it.

For an email or an attachment, the order differs. The connector's server retrieves the item in order to read its label. It then withholds the item from Claude if the label is blocked or can't be determined. Kofi's email path therefore shows retrieval first and the check second.